**Labeling sessions in a list with the Python Agent SDK**

A session picker needs a label for every row. The Python Agent SDK supplies one display string drawn from a custom title, the latest prompt, an auto-generated summary, or the session's first prompt, and exposes it as `SDKSessionInfo.summary`. A narrower value also exists: the user-set title, replaced by the auto-generated title when no user title exists. That one is `SDKSessionInfo.custom_title`, which may be `None`. A value in `custom_title` therefore does not prove that a person chose the title.

```python
from claude_agent_sdk import list_sessions

labels = [s.summary for s in list_sessions(directory="/path/to/project")]
```